**Q: We paired one workspace in our Slack Enterprise Grid using the `workspace_` code. Does that cover everyone in the Grid who DMs Claude?**

It doesn't. Claude Tag answers a one-to-one direct message according to the pairing of the sender's home workspace. A `workspace_` code pairs only the workspace where `@Claude connect` was sent, so that pairing doesn't extend to senders whose home workspace is a different one. Only the Grid-wide pairing, made with the code beginning `enterprise_`, covers direct messages from every workspace in the Grid. A Slack Org Owner or Org Admin gets that code by sending `@Claude connect`, and an Owner in your Claude organization uses it to pair the Grid.